# Design note: two clocks for a tool change in the Go SDK tool runner

A mid-conversation tool change in the Anthropic Go SDK's tool runner (`AddTools`, `AddToolParams`, `RemoveTools` or `RemoveToolsByNames`, all requiring the `inline-tools-2026-09-15` beta in `Betas`) happens at two different moments. The runner's own behavior changes right away, while the model hears about the change later.

**The local clock.** `AddTools` makes the runner use the tool immediately, in place of an earlier one with the same name. If the message you are handling already contains a call to that name, the replacement handles it, even though its full definition only reaches the model with the next request.

**The model's clock.** Everything you change while handling one message is batched, in call order, into one system message. Its position depends on the situation:

| Situation | When the model is told |
|---|---|
| Ordinary turn | Right after that turn's tool results |
| Before the first request | After your first message |
| After a `pause_turn` message | One request later |
| Runner starts by resuming a stopped turn | The changes wait |
| After the final message | Never |

The `pause_turn` delay has an API reason. The runner returns the paused message unchanged so that the turn resumes, and the API does not take a tool change directly after a paused turn.

**Compaction.** `CompactBeforeNextTurn` (beta `compact-2026-09-04`) schedules a summary that replaces the message history. That compaction carries pending tool changes, unless it follows the final message.

One gap remains. In rare cases a compaction response arrives without `tool_changes` even though the summarized messages added or removed tools. The model then returns to the set in `Params.Tools`, and the runner does not detect the reversion. Code that depends on the change should call `AddTools` or `RemoveTools` again after that compaction.